**Keeping a cap while giving a session more room**

A developer whose Claude Managed Agents session has paused at its spend ceiling may want it to continue while staying bounded. Clearing the cap now and restoring it later does not work in the Managed Agents beta, because once the cap is gone that session can never take another. The option that preserves the limit is to update the session with a new `max_list_cost` above the cost consumed so far. Reserve `"budget": null`, the removal update, for sessions meant to run uncapped from then on.